Gradient Labs treats Claude as the core AI foundation of its customer support platform for financial institutions. Anthropic's case study states that, on this foundation, the company can tackle advanced customer operations use cases such as money laundering and fraud investigations. It also says Gradient Labs continues refining the platform to handle complex scenarios while maintaining regulatory compliance and quality standards.